A software developer curious about multi-agent design assumes that the coordinator of a proof search reads each helper's answer to decide whether it is done. Looking at how one such system works, he finds that it doesn't.

In `/math-proof:siege`, a skill of the math-proof plugin for Claude Code, workers write their answers to files, and the orchestrating session does not read them beyond confirming that they exist with `test -s`. Which answers are finished is decided by the bookkeeping script's `answers` command, never by the orchestrator. The skill writes the call as follows, where SCRIPT is the bookkeeping script, DIR the run directory and each {Q} a query file stem such as round2_q1:

```
SCRIPT answers DIR {Q1} {Q2} …
```

It runs only after all the wave's workers have returned, and it reports each query as answered, partial or no answer. Reading answers for their mathematics is the judge's job.